# Questions about cache savings after a refusal retry

These answers concern fallback credit, a beta feature of the Messages API enabled by the `fallback-credit-2026-07-01` header. A refusal can return a token in `stop_details`, and a retry on another model that sends it pays the cache read price for content that would otherwise be cached a second time.

**How much of the bill does the credit touch?**
Only the part that the refused request read from the prompt cache. The refusal itself and the retry's remaining tokens are billed as usual.

**Which number in the response shows the saving?**
Look at `usage.fallback_credit` on the retry. A status type of `redeemed` means the credited tokens left `cache_creation_input_tokens` and were counted under `cache_read_input_tokens`. For a conversation with 100,000 cached tokens, a redeemed retry can report 0 for cache creation and 100000 for cache reads.

**My refusals show `null` for the token. I use Resumable Messages. Is that expected?**
Yes. When a request turns on `resumption`, its refusals carry `null` in `fallback_credit_token` and in `fallback_has_prefill_claim`, and such a request isn't allowed to send `fallback_credit_token`. Retry on another model instead: the resumption token gives the same credit.

**Which models have the feature on the Claude API?**
Ten models are in the beta there: Claude Fable 5.2, 5.1 and 5; Claude Mythos 5.2 and 5.1; Claude Opus 5.6, 5.5 and 5; and Claude Sonnet 5.6 and 5.5. The same ten are covered on Microsoft Foundry (hosted on Anthropic) and on Claude Models on Google Cloud, both Anthropic managed and Google managed.